Halfway through a long refactoring conversation, Tomás notices that the Claude Code display has begun to flicker while Claude works. He wants the steadier display but worries about two things: losing the conversation he has built up over an hour, and having to repeat the change every morning.

Neither worry applies to the `/tui fullscreen` command. Typed at the Claude Code prompt, it switches to fullscreen rendering, the mode in which you scroll with the mouse or PageUp inside Claude Code, and it saves that preference.

```
/tui fullscreen
```

His conversation relaunches intact, so the refactoring discussion carries on. Later sessions also open in fullscreen, with one exception: if a fullscreen start fails, that no longer holds. In screen reader mode, outside attached background sessions, the command prints an explanation and does not switch.